Every month, a security lead at a ticketing marketplace takes a screenshot of the trusted network list for the company's Claude organization and compares it with the last one to spot edits. The list belongs to IP allowlisting, the beta feature that denies covered requests from addresses outside approved ranges.

The Compliance API can replace the screenshots. If it is set up for the organization, its Activity Feed records changes to the allowlist, so the lead can audit them there.

This record matters when the checkbox **Allow admins to access this settings page from any IP address** (Claude Console) or **Allow owners to access this settings page from any IP address** (claude.ai) is selected. An attacker with a compromised admin or owner session could then edit the list remotely, and the Activity Feed records allowlist changes for review.